**When the router starts answering and calling tools**

A router that has been sending work to subagents has to become an agent that may answer and call tools itself if the system is to run as a single loop. That conversion is not a change of its own. It happens together with the first fold, the first time a subagent is absorbed into the main agent as a skill, tools, or both, and the two make up one change. This rule is set for the Worklist of `single-loop/PLAN.md` in the audit step of Anthropic's single-agent-loop-kit.